The rowing-club logbook that one volunteer maintains in C# should let Claude total the distances of two sessions. He has described the two inputs, `a` and `b`, but is stuck on how the values reach his code and how the total gets back.

In the Claude API's C# SDK, the tool runner (beta) executes a `BetaRunnableTool`'s `Run` delegate whenever Claude calls that tool. The delegate has the form `(toolUse, _) => { ... }`, and the arguments sit in `toolUse.Input`, indexed by name:

```csharp
Run = (toolUse, _) =>
{
    var a = toolUse.Input["a"].GetDouble();
    var b = toolUse.Input["b"].GetDouble();
    return Task.FromResult<BetaToolResultBlockParamContent>($"{a + b}");
},
```

Numeric arguments are read with `GetDouble()`. A text argument uses `GetString()`, as in `toolUse.Input["location"].GetString()`. The sum leaves as text: structured data such as a number is encoded as a string first, here through the interpolation `$"{a + b}"`.